An Anthropic SDK profile, the named configuration also read by the `ant` CLI, uses two files under the configuration directory `<config_dir>`.

`<config_dir>/configs/<profile>.json` contains `version`, the `authentication` block, `organization_id`, `workspace_id`, and `base_url`. It is non-secret and safe to commit or build into an image.

`<config_dir>/credentials/<profile>.json` contains `version`, the cached `access_token`, `expires_at`, and, for interactive sign-in, `refresh_token`. This file is secret, and the SDK writes it with mode `0600`.